The **Claude Code notice** is a warning in local Code sessions of Claude Desktop 18.19841.1 and later. It appears on a macOS or Linux device when the sandbox for shell commands is turned on but fails to start. Shell commands then run free of the sandbox's limits, and the administrator's collector receives no event about the failure. The absence of the notice proves nothing: a session on Windows, for example, can run commands unsandboxed without it. The notice also stays away when `bubblewrap`, a Linux package the sandbox depends on, can't start and every shell command fails.